Dmitri maintains an inventory MCP server for a bicycle shop and wants stock levels to appear in Claude as an interactive panel. He expects to shop for two libraries: one for the Node server to announce the panel, and another for the page itself to exchange messages with Claude.

One package covers both jobs. The MCP Apps SDK (GitHub repository `modelcontextprotocol/ext-apps`, npm package `@modelcontextprotocol/ext-apps`) is for building MCP Apps, which are interactive UIs that an MCP server renders inside a Claude conversation. Its first half is a set of server helpers that attach UI metadata to tools and resources. Its second half is a small browser client, `App`, that the UI loads to talk to the host.

```js
// server side
import { registerAppTool, registerAppResource, RESOURCE_MIME_TYPE } from '@modelcontextprotocol/ext-apps/server';

// inside the UI's <script type="module">
import { App } from "https://unpkg.com/@modelcontextprotocol/ext-apps@1.7.5/dist/src/app-with-deps.js";
```